A copyright-focused media lawyer decides that trademarks no longer belong in his remit and asks his assistant to take them out of scope. He has forgotten that a trademark watch service is still configured elsewhere in his settings.

The `/ip-legal:customize` skill, part of the ip-legal plugin in Anthropic's claude-for-legal repository, anticipates this. It tells Claude to flag the tension whenever a change would make the IP practice profile internally inconsistent. His case is one of the skill's two examples: trademark out of scope while a trademark watch service is configured.

The other example is an aggressive enforcement posture combined with "all C&Ds go to outside counsel", where C&D means a cease-and-desist letter.

Under this guardrail, Claude's instruction is to point out the conflict to the lawyer when his requested edit would create it.